**New operator rules at turn ten, with the cache intact**

Ten turns into a chat, an application may decide that Claude should switch to metric units, and it wants the earlier turns to stay cached. The Messages API handles this on supported models only. The application places the instruction immediately behind a user turn and keeps sending it there as the conversation continues. It has the same authority as an instruction in the top-level `system` field, and it doesn't invalidate the prompt cache for anything that precedes it. The feature is the mid-conversation system message:

```json
{"role": "system", "content": "Use metric units from now on."}
```